To lint each file as Claude writes or edits it, a Claude Code plugin needs a hook of type `command` that reads the file's path with `jq` and passes it to `npm run lint:fix`. The hook is registered under the `PostToolUse` event and limited by the matcher `Write|Edit`:

```json
{
  "hooks": {
    "PostToolUse": [
      {
        "matcher": "Write|Edit",
        "hooks": [{ "type": "command", "command": "f=$(jq -r '.tool_input.file_path') && npm run lint:fix -- \"$f\"" }]
      }
    ]
  }
}
```

This JSON goes in the plugin's `hooks/hooks.json` file, under the plugin's own directory.